Requests in a Claude API agent loop have two parts with different behavior: a fixed beginning and a history that lengthens with each turn. A dependable prompt caching setup treats them separately. The growing history is left to top-level automatic caching, while the fixed beginning gets a single explicit `cache_control` breakpoint. That marker matters because automatic caching alone amortizes cost only within one conversation, and the static prefix may be shared by many.